When a new invention disclosure needs an early look at novelty, obviousness, §101 and bar dates, the Claude for Legal command for that first-pass screen is `/ip-legal:invention-intake`. When the concern is possible infringement, triage spanning all four IP rights comes from `/ip-legal:infringement-triage`. Anthropic ships both commands in the ip-legal plugin of the anthropics/claude-for-legal repository, and an attorney reviews and takes responsibility for the resulting work.